**Scheduling a daily project digest with Claude Tag**

Claude Tag can post a project digest on a recurring schedule, and one Slack message in the project channel is enough to set it up. This prompt creates a digest that posts every weekday:

```text
@Claude every weekday at 5pm, post a project digest: what moved today, what's blocked, and what hasn't been touched in three days.
```

The message states both the schedule and the content each digest should cover.